Pull requests that touch prompt-building code at an online bookstore carry a checkbox: "looked at token reuse by hand." Reviewers of the recommendation bot, which uses the Claude Python SDK, tick it from memory.

Claude prompt caching needs verifying through the response `usage` fields whenever prompt-assembly code changes, and checking only at setup is not enough, because a broken cache raises no error. A standing check beats a one-time look. One option is an integration test that sends the same request twice and asserts that the second response was served from cache:

```python
# second_response: the response to a second, identical request
assert second_response.usage.cache_read_input_tokens > 0
```

`cache_read_input_tokens` counts the tokens served from cache on that request. The other standing option is monitoring on the usage fields. Either one replaces the checkbox with something that keeps running.